**Q: We're on the Team plan. My understanding was that Claude Tag covers us too, not just Enterprise. Did I get that right?**

You did, as of August 28, 2026. On that date Anthropic stated that Claude Tag was available on both Team and Enterprise plans. Two conditions went with that statement: Claude Tag was in public beta, and the availability was on Anthropic's first-party service. Claude Tag brings Claude into chat tools like Slack, where you tag @Claude in a thread the way you would a colleague, and it picks up the conversation's context, completes the task and posts the results back in the thread. Workspace setup is at claude.ai/admin-settings/claude-tag.